`repository_not_available` is a status `400` repository error in the Claude Tag API (beta, Claude Enterprise organizations only). It means that an added entry, one not in the same list in a current read, names nothing that Claude's GitHub App reaches in a GitHub organization connected in claude.ai. The response lists each such entry in `error.details.repositories`. Check every listed entry against the connection in claude.ai and against the App's installation.